The MCP Registry Moderation Policy, which governs the official Model Context Protocol (MCP) Registry in preview, does not remove a server for doing the same thing as another server, or for providing or containing adult content. Each allowance has a neighboring case that is removed. The same server submitted multiple times under different names is spam, and obscene content is illegal content. The registry removes both spam and illegal content.